**Q: Our wrapper script pipes a key into `ant` with `--api-key-stdin` and sometimes adds `--profile`. Can those stay as a fallback when we use Claude Models on Google Cloud (Anthropic managed)?**

They can't act as a fallback, because the `ant` CLI ranks them above the Google Cloud settings. Remove `--api-key-stdin`, `--auth-token-stdin` and `--profile` from the command line. The environment variables `ANTHROPIC_API_KEY`, `ANTHROPIC_AUTH_TOKEN` and `ANTHROPIC_PROFILE` outrank the Google Cloud settings in the same way, so clear them:

```bash
unset ANTHROPIC_API_KEY ANTHROPIC_AUTH_TOKEN ANTHROPIC_PROFILE
ant auth status
```

Any one of the six is enough to take precedence, as are Anthropic's Workload Identity Federation variables. When everything is cleared, the status output names `Google Cloud` as the active credential. Use `ant` 1.43.0 or later.